**The `agent.thinking` event**

`agent.thinking` is an event in the Claude Managed Agents event stream. According to the Chat SDK × Claude Managed Agents quickstart in anthropics/claude-quickstarts, it is start-only: Managed Agents says that the model is reasoning, not what it is reasoning about. The quickstart passes the event along to its activity feed, a live progress channel kept apart from the chat messages, alongside tool calls, tool results and retries.